Several keys in a Claude apps gateway policy's `desktop` block, which holds Claude Desktop settings in `gateway.yaml`, require a minimum Claude Code version on the gateway server:

- `userPluginMarketplacesEnabled` and `userPluginUploadsEnabled` need v2.1.260 or later.
- `blockReadsOutsideWorkingDirectories`, `disableBypassPermissionsMode`, `configRecheckIntervalMinutes`, and `sshClientPath` need v2.1.281 or later, as do the `required` value of `microsoftAuthBroker` and the `continuousAccessEvaluation` field of a Microsoft 365 `managedMcpServers` entry.
- `sshTransport` needs v2.1.293 or later.